**Design note: rendering citations while a response streams**

Our chat interface streams answers from the Claude API's Messages API and shows a footnote beside each supported claim. This note records how citations reach the client during streaming.

A cited response consists of multiple `text` content blocks. Some hold a claim and have a `citations` list. Others hold linking phrases such as "According to the document, " and may have no citations. The renderer therefore tracks state per block and accepts blocks that finish without any citation.

Streaming delivers citations through `content_block_delta` events, using the delta type `citations_delta`. One delta holds exactly one citation, which belongs on the `citations` list of the current `text` block. The events for a block look like this:

```sse
event: content_block_start
data: {"type": "content_block_start", "index": 0, ...}

event: content_block_delta
data: {"type": "content_block_delta", "index": 0,
       "delta": {"type": "text_delta", "text": "According to..."}}

event: content_block_delta
data: {"type": "content_block_delta", "index": 0,
       "delta": {"type": "citations_delta",
                 "citation": {
                     "type": "char_location",
                     "cited_text": "...",
                     "document_index": 0,
                     ...
                 }}}

event: content_block_stop
data: {"type": "content_block_stop", "index": 0}
```

The citation delta shares its `index` with the block's `text_delta` events and falls between `content_block_start` and `content_block_stop`. Our renderer opens a record on start, appends words on `text_delta`, appends `delta.citation` on `citations_delta`, and finalizes the footnotes on stop.

The event's `index` identifies a response block. The `document_index` inside the citation identifies an input document, with 0 as the first. Footnote labels come from `document_index` and `document_title`, which every citation type includes.